**Q: New to this API. How do I get page two of local sessions, and can I step backwards or decode the token to jump ahead?**

Each response from the Claude Compliance API's `GET /v1/compliance/apps/sessions/local` includes a `next_page` cursor, prefixed `page_`. Send that value back as the `page` query parameter, and stop when `next_page` is null, which means there is no further page.

```bash
curl "https://api.anthropic.com/v1/compliance/apps/sessions/local?page=$NEXT_PAGE" \
    -H 'anthropic-version: 2026-10-21' \
    -H "Authorization: Bearer $ANTHROPIC_COMPLIANCE_API_KEY"
```

Here `$NEXT_PAGE` holds the previous response's `next_page` value. Pagination is forward-only, so no reverse cursor exists. Don't decode the token either: treat it as an opaque string, because its format may change without notice.